# Why files under `.claude/` don't trigger the commit prompt

Settings that an operator seeded and runtime state that the CLI wrote, such as the scheduler lock, worktrees and routine state, sit in a session's `.claude/` directory. None of it is work that Claude needs to push, so the reference Stop hook for Claude Code self-hosted environments (public beta, Team and Enterprise) ignores that whole directory while it looks for staged, unstaged and untracked changes. The script, `stop-hook-nudge.sh`, does so with an exclude pathspec on its status command:

```sh
git status --porcelain --ignore-submodules=dirty -- . ':(exclude).claude/'
```